**When only Anthropic's servers choose the claude.ai Project**

In most Claude Code sessions, an environment variable, the `/project` command or a settings file can name the claude.ai Project for usage reports. One kind of session sends none of those and uses solely the server-assigned Project: the cloud session. For this to work, v2.1.332 or newer of Claude Code has to be in the session's environment. A Project may still go unsent where the claude.ai sign-in, Anthropic API, or `CLAUDE_CODE_ATTRIBUTION_HEADER` requirement isn't met.